**A Git hook that grabs the wrong block**

To draft commit messages for a drone-firmware project, a developer's hook calls `claude-opus-5-6` through the Anthropic CLI (`ant`) and reads whichever content block comes first. On some runs that block is not the reply.

A response from `ant messages create` holds a list of content blocks, each with a `type`, and the first one can be a thinking block. Selecting by type avoids any dependence on position. `--transform` takes a GJSON path, which can match on a field's value, and `-r` (`--raw-output`) prints the string unquoted:

```sh
ant messages create --model claude-opus-5-6 --max-tokens 1024 \
  --message '{role: user, content: [{type: text, text: "Draft a commit message for a battery-alarm fix."}]}' \
  --transform 'content.#(type=="text").text' -r
```

No `jq` step is required, since the CLI extracts the field itself.